In 12 minutes of video, a learner can see Delegation, Description, Discernment, and Diligence examined one by one and watch them combine into the Two Nested Loops. The surrounding lesson aims for more: describing those four competencies, recognizing both loops in action, and understanding how the course applies them. That lesson is titled "The 4D Framework" and belongs to AI Fluency for Creative Work on Claude Academy.